**Claude's 28 security integrations: do only some use the Compliance API, with the rest built on something else?**

No, every one of them rests on the same foundation. Anthropic said that all 28 security and compliance integrations for Claude, including those that were in preview or coming soon at the announcement, are built on the Claude Compliance API. That API provides programmatic access to two kinds of data. The first is conversation content from Claude Enterprise, and the second is activity events across Claude Enterprise and the Claude Platform.